# Design note: a team's own Claude Code plugin marketplace

**Context.** A team has written several Claude Code plugins and wants colleagues to install them from one catalog while continuing to use plugins from `claude-plugins-official`. Claude Code supports this: users can create a marketplace (a catalog of plugins) and operate it next to Anthropic's marketplaces.

**Layout.** The team follows the common pattern for marketplaces outside Anthropic's, which is a GitHub repository with the catalog file at `.claude-plugin/marketplace.json` in the repository's root. All names below are invented for this note.

```
example-team/claude-plugins
└── .claude-plugin/
    └── marketplace.json
```

**Two identifiers.** Colleagues will type two separate values, and the setup instructions need to keep them apart.

| Identifier | Where it comes from | Where it is typed |
| --- | --- | --- |
| `example-team/claude-plugins` | The repository's owner and name | After `/plugin marketplace add` |
| `example-catalog` | The `name` field in `marketplace.json` | After `@` in `/plugin install` |

Whatever the team writes in the `name` field becomes part of the install command that colleagues type, so it deserves a deliberate choice.

**Setup instructions.** In a Claude Code session, each colleague registers the repository and installs what they need:

```
/plugin marketplace add example-team/claude-plugins
/plugin install <plugin>@example-catalog
```

**Review.** A catalog like this one is a third-party marketplace, and Anthropic doesn't review those. The instructions therefore open by sending colleagues to Claude Code's "Plugin security and trust" guidance, to be read before they run the add command.